Price, ratings and facilities are three examples of criteria for narrowing an accommodation search made inside Claude. A user first asks for a stay in a prompt, for instance a pet-friendly beach house in Miami, and can filter what comes back by whichever criteria matter most. Both abilities, asking by prompt and filtering, are claims made in the claude.com marketplace listing for the Booking.com plugin.